**A 30-second run that took slightly longer**

Amara schedules a half-minute stress run against her archive-search MCP server and notices that the reported time overshoots. She suspects a timer bug.

The overshoot is expected in an MCP Inspector load test. `--load-duration` stops new calls from starting, but calls in flight are allowed to finish, so `elapsedMs` can exceed the window by up to one call.

```json
{ "durationMs": 30000, "elapsedMs": 30012.4 }
```

A slow call can't hold the run open indefinitely, because each call is still bounded by the server's request timeout, set as `requestTimeout` in the catalog or config file. A run that reaches its duration is also measured over at least the whole window. A `--load-rate 1` run over five seconds therefore reports 1 call per second.